**An email arrives while another call is open**

One script reads an inbox while a different call is still waiting for its result. The script hands an email's text to the agent, and the agent might take it for the result of the open call. If an attacker had a hand in that text, it might also be written to push the agent toward something else. Tickets and fetched pages pose the same danger. An attempt to redirect the agent this way is called indirect prompt injection, a risk in Claude Managed Agents (beta) sessions where async tools let the agent call tools from scripts.